**Q: I've always kept lending positions out of the general swap clearing account. Does the TRES ERP rule skill agree with that?**

Yes. The tres-erp-rule-suggestions skill, part of the TRES Finance plugin for Claude Code, says that lending tags deserve separate clearing. Transactions tagged LENDING LOCKUP/RETURN should get a dedicated "Staked Asset" clearing account, and they should not be lumped in with SWAP/BRIDGE. The reason it gives is visibility: a separate account shows the assets that are deployed in lending protocols. SWAP and BRIDGE keep their own clearing rule, the symmetric kind that sets `income_account` and `expense_account` to the same account.